**The habits of mind behind risk assessment**

Much of the risk assessment reference in Anthropic's bio-research plugin (Skill 2 of its scientific-problem-selection skill) concerns how scientists behave when a project rests on a doubtful assumption. The central hazard it names is the "Ostrich Pattern," meaning avoidance of the scary experiment. The skill grants that this is human nature, yet classes it as a critical failure mode.

Several of the skill's warning signs concern such behavior in planning. A scientist may reason that high-risk assumptions will "probably work out," or may intend to "start with the easy stuff" and leave the risk tests aside. A further sign is being unable to articulate clear go/no-go criteria, the results that would mean continuing, pivoting or stopping.

Three principles push in the other direction. The first, "Try to Convince Yourself You're Wrong," sets critical evaluation as the goal in place of confirmation bias. The second, "Ignore Everything But Key Risk Points," warns against distraction by easy tasks, since the high-risk assumptions are not going away. The third, "Early and Often," asks for go/no-go experiments to be designed as soon as they are feasible.

Facing risk does not mean removing all of it. The principle "No Risk, No Interest" defines the target as understood, quantified, manageable risk rather than zero risk. The same attitude extends to presenting an idea: the skill maintains that openly acknowledging risk makes a case more convincing, not less.